**Q: How do I take one person out of a Zoom Phone call queue without clearing everybody?**

Include the member's ID in the path. In the Zoom Phone API, DELETE `/phone/call_queues/{callQueueId}/members/{memberId}` (`unassignMemberFromCallQueue`) unassigns one member. A DELETE on the shorter path, `/phone/call_queues/{callQueueId}/members`, unassigns all members (`unassignAllMembers`).

That shorter path also handles the other membership tasks. GET on `/phone/call_queues/{callQueueId}/members` lists the queue's members (`listCallQueueMembers`), and POST on it adds members (`addMembersToCallQueue`). All four operations are listed under the Call Queues tag in the Phone API reference of the Zoom plugin, a partner-built plugin in Anthropic's knowledge-work-plugins repository.